**Q: Contractor for federal tax, but fails a state wage/hour test. How does the claude-for-legal worker-classification skill report a split like that?**

It reports the split openly. The skill in Anthropic's employment-legal plugin uses this very situation as its example: a worker who is defensible as an independent contractor for federal tax but fails a state wage/hour test. When tests give different answers for different purposes, Claude is instructed to say so explicitly and to name the controlling purpose and jurisdiction. A purpose is the legal question that a test governs, such as federal payroll tax, state wage/hour, unemployment insurance or workers' compensation, and the skill runs each purpose on its own track.